# Which URL and credentials update an environment on each platform?

The beta Update Environment method can be called through the Claude API directly, through Claude Platform on AWS, or through Google Cloud (Anthropic managed). The three sample requests share a JSON body and the headers `anthropic-version: 2026-10-21` and `anthropic-beta: managed-agents-2026-04-01`. They differ in address and authentication.

**If you hold an Anthropic API key,** call the Claude API itself and pass the key as a bearer token:

```bash
curl https://api.anthropic.com/v1/environments/$ENVIRONMENT_ID \
    -H 'Content-Type: application/json' \
    -H 'anthropic-version: 2026-10-21' \
    -H 'anthropic-beta: managed-agents-2026-04-01' \
    -H "Authorization: Bearer $ANTHROPIC_API_KEY" \
    -d '{"description": "Python environment with data-analysis packages."}'
```

**If you work on Claude Platform on AWS,** the address is `https://aws-external-anthropic.$AWS_REGION.api.aws/v1/environments/$ENVIRONMENT_ID`. The request is signed with curl's `--aws-sigv4 "aws:amz:$AWS_REGION:aws-external-anthropic"` option and `--user "$AWS_ACCESS_KEY_ID:$AWS_SECRET_ACCESS_KEY"`. Two further headers go with it: `x-amz-security-token: $AWS_SESSION_TOKEN` and `anthropic-workspace-id: $ANTHROPIC_AWS_WORKSPACE_ID`.

**If you work on Google Cloud (Anthropic managed),** the project and workspace are part of the path: `https://claude.googleapis.com/v1/projects/$ANTHROPIC_GOOGLE_CLOUD_PROJECT/locations/global/workspaces/$ANTHROPIC_GOOGLE_CLOUD_WORKSPACE_ID/invoke/v1/environments/$ENVIRONMENT_ID`. The bearer token comes from gcloud, in the header `Authorization: Bearer $(gcloud auth application-default print-access-token)`.

Someone porting a script between the two clouds should watch where the workspace and location are given. The AWS request names the workspace in a header and puts the region in the hostname and the signing string. The Google Cloud request names the workspace in the URL and uses `locations/global`. All three URLs end in `/v1/environments/$ENVIRONMENT_ID`.